# Choosing between an organization key and a tenant key for the Claude for Government Compliance API

The Compliance API is the audit event feed that every Claude for Government organization has by default. The portal in which its key is created decides which events the key returns.

**Choose an organization key when the feed should cover one organization.** In the organization admin portal, open **Settings > Admin API keys** and create a key with **Compliance activity feed** selected. The key returns that organization's events and no others, whoever holds it.

**Choose a tenant key when the feed should cover every organization in the tenant.** This key comes from the tenant admin portal, which only tenant administrators can open. Under **Settings > Admin API keys**, select **Compliance activity feed** under **This key can read**, enter a name, click **Create key**, and copy the key before clicking **Done**. A portal that shows **Settings > Compliance API keys** instead asks only for a name.

**Choose a tenant key also when tenant-level activity matters.** Besides each organization's events, it returns changes to single sign-on, to the list of tenant administrators and to tenant-wide settings. Events that belong to no single organization arrive with `organization_id` and `organization_uuid` set to `null`.

| | Organization key | Tenant key |
| - | - | - |
| Created in | Organization admin portal | Tenant admin portal |
| Organizations covered | One | All in the tenant |
| Tenant-level activity | Not returned | Returned |

Some properties do not depend on the choice. Either key is displayed a single time and has no expiry. Both are rotated and revoked the same way, on the page where the key was created. The Compliance API is read-only, so a compromised key of either kind cannot alter anything in an organization.